`user_ids[]` and `organization_ids[]` both interact with `project_ids[]` on `GET /v1/compliance/apps/sessions/remote`, where the Claude Compliance API lists remote sessions, meaning those that run in the cloud. Once a request contains `project_ids[]`, it may not contain `user_ids[]`, and it must carry exactly one `organization_ids[]` value. A violation of either rule gets a 400 `invalid_request_error`, with one of these messages:

```text
project_ids[] cannot be combined with user_ids[].
```

```text
project_ids[] requires exactly one organization_ids[] value.
```